**The Email Address on a Claude Account**

A Claude account keeps the email address it was created with. At this time that address cannot be changed, so the choice made at sign-up matters: anyone creating a Claude account should pick an email address they will have long-term access to.

People still sometimes need to use Claude under a different address. Because the existing account cannot be edited to point at the new address, the person uses a new Claude account for that address and winds down the old one. Winding down has three steps:

1. Cancel the paid plan, if the old account has one. The paid plans in question are Pro and Max.
2. Have the phone number unlinked from the old account. This matters to anyone who wants to verify the new account with the same number.
3. Delete the old account.

Deletion belongs at the end of this sequence. The old Claude account should be deleted only once its subscription has been cancelled and its phone number has been unlinked from it.

The last step also cannot be undone. Deleting a Claude account is permanent, and the chats saved in it are no longer accessible afterward. A person who wants to keep what the old account holds is advised to export their Claude data first and delete the account after the export.